A recruiter wants only what one hiring manager wrote after a certain date, across both chat and email, though the two tools narrow their searches differently. Anthropic's enterprise-search plugin has a search skill that tells Claude to respect the user's filter syntax and apply it appropriately for each source. The filters it extracts are `from:` for sender or author, `in:` for channel, folder or location, `after:` and `before:` for dates, and `type:` for content type. Claude translates them per tool. In chat, `from:` maps to the sender, `in:` to the channel or room, and dates to time range filters. In email, `from:` maps to the sender, dates to time range filters, and `type:` to attachment filters or subject-line searches. The recruiter writes `from:` and `after:` once.